**Code review: Python helpers that lose Claude's tool requests on Amazon Bedrock**

This Python code calls Claude through the Amazon Bedrock Converse API and is about to gain tool support.

```python
def add_assistant_message(messages, text):
    messages.append({"role": "assistant", "content": [{"text": text}]})

# end of chat()
response = client.converse(**params)
return response["output"]["message"]["content"][0]["text"]
```

**Comment 1: `chat()` keeps only the first part's text.** The complete list of content parts lives at `response["output"]["message"]["content"]`. When Claude wants a tool, that list includes a `toolUse` part describing the call, and this function throws it away. Return both values:

```python
text = response["output"]["message"]["content"][0]["text"]
parts = response["output"]["message"]["content"]
return text, parts
```

**Comment 2: the message helper assumes a string.** After a tool call, the next request has to contain the original user message, the assistant message with both its text and `toolUse` parts, and a user message holding the ToolResult part (the tool's output). Storing the assistant turn in full means accepting a list. Branch on the type:

```python
def add_assistant_message(messages, content):
    if isinstance(content, str):
        assistant_message = {"role": "assistant", "content": [{"text": content}]}
    else:
        assistant_message = {"role": "assistant", "content": content}
    messages.append(assistant_message)
```

Make the same change to `add_user_message`, with `"role": "user"`. A string gets wrapped in a text part, and a parts list is stored unchanged.

**Comment 3: callers need a way to spot tool use.** The revised `chat()` still does not return the response's `stopReason` field. Until it does, callers can look through the parts for an entry that has a `toolUse` key:

```python
wants_tool = any("toolUse" in part for part in parts)
```